More than a third of the top 50 asset managers, plus tier-1 investment banks and law firms, were customers of one AI platform for institutional finance, according to the claude.com article "Working at the frontier: How Hebbia builds AI for financial diligence that can't miss a detail," dated July 13, 2026. The company behind that platform is Hebbia, and its product is software that financial professionals use for research and diligence.